# Timeline of a Helm rollout that removes one route from an MCP tunnel

An administrator of a Claude Enterprise MCP tunnel on Kubernetes deletes a route from `values.yaml` and deploys the edit with Helm. The stages unfold in this order.

**The command starts.** Three commands are joined with `&&`, using the chart version and digest that the administrator recorded:

```bash
helm upgrade mcp-tunnel \
  oci://us-docker.pkg.dev/anthropic-public-registry/charts/tunnel:<chart-version>@<chart-digest> \
  -n mcp-tunnel \
  -f values.yaml &&
  kubectl -n mcp-tunnel rollout status deployment/mcp-tunnel &&
  kubectl -n mcp-tunnel get pods -l app.kubernetes.io/component=gateway
```

**Helm reads the values.** The complete file arrives through `-f values.yaml`. Had the administrator used `--reuse-values`, Helm could have kept the very route that this change removes.

**Old tunnel clients stop.** Each one turns away new requests and gives the calls that it already holds as long as 60 seconds to end. If that window is too short for the team's calls, the Helm upgrade options cover extending it. They also cover the case of a lost chart digest.

**The rollout is followed.** `rollout status` watches `deployment/mcp-tunnel`, and the final command lists the pods labeled `app.kubernetes.io/component=gateway`.

**The administrator judges the pod list.** There are two outcomes:

* No old pod is left and each new pod is Ready, meaning connected to Anthropic. The change is complete.
* The new pods do not become Ready. The administrator corrects the cause immediately, because any old pods still in the list serve only until their next restart.